**The access token in the last stage of MCP authorization**

The access token is the credential that the authorization server issues to an MCP client. In the example flow of the Model Context Protocol (MCP) specification 2026-07-28, the client that holds one turns back to the MCP server and sends its MCP request with the token. The MCP server returns the MCP response. From then on, MCP communication continues with the valid token.